"What's the smallest request that tells me how Claude is set up for our brewing division?" asks a developer at a beverage company. He has the division's organization UUID and wants to see real output in a terminal before writing a scheduled job.

One GET call to the Compliance API's effective organization settings endpoint does it. Put the UUID of an organization linked under your parent organization in the path where `{org_uuid}` stands, send a Compliance Access Key in the `x-api-key` header, and include the `anthropic-version` header:

```bash
curl --fail-with-body -sS \
  "https://api.anthropic.com/v1/compliance/organizations/{org_uuid}/settings" \
  -H "x-api-key: $ANTHROPIC_COMPLIANCE_ACCESS_KEY" \
  -H "anthropic-version: 2026-10-21"
```

The key must carry the `read:compliance_org_data` scope. Compliance Access Keys start with `sk-ant-api01-`; an Admin API key (`sk-ant-admin01-...`) gets 403 Forbidden. The reply holds the enforced settings for that one organization in a `settings` list.